A new system prompt has to roll out to a conversation that is already running on a summary plus several recent turns. Swapping it in directly puts one thing at risk, the thinking in those recent turns, and nothing else; the same goes for a revised tool list. To avoid the loss, work in two steps with Claude API on-demand compaction (beta `compact-2026-09-04`). First compact the entire conversation so that no turns are kept. Then send the new `system` or `tools` on the following request.